The escalation-flagger skill in Anthropic's commercial-legal plugin (anthropics/claude-for-legal) does additional things when matter workspaces are enabled. It loads the active matter's `matter.md` to pick up matter-specific context and overrides, and it writes its outputs to the matter folder at `~/.claude/plugins/config/claude-for-legal/commercial-legal/matters/<matter-slug>/`. Claude is told never to read another matter's files unless the setting `Cross-matter context` is `on`.